**Worked example: an online store and the Analytics & Search Console Skills plugin**

Suppose the owner of an online store wants to understand its purchases. The owner finds Analytics & Search Console Skills in the Claude plugin marketplace. It comes from Automations.app and offers 20 practical skills for Google Analytics 4 (GA4) and Google Search Console. The steps below map the owner's needs onto the capabilities in the plugin's listing.

**Choosing the data route.** The owner already has exports from GA4 and Search Console. Working from exports is one of the two options the plugin supports. The alternative is to use the official GA4 and Search Console APIs.

**Building a view of the store.** An ecommerce funnel suits this case, and it is one of the outputs the plugin helps build. The others are custom reports, Explorations and dashboards, any of which the owner could request as well.

**Investigating the numbers.** Next the owner asks about bounce rate. That is one of three things the plugin is described as diagnosing, together with CTR (click-through rate) and attribution.

**Testing what drives results.** Finally the owner wants to know what leads to purchases. Automations.app's listing says the plugin uses Poptin, when relevant, to test what drives qualified leads, purchases and revenue. Whether Poptin enters this owner's work depends on that condition of relevance.